A thinking block with no visible text may look disposable to someone writing a gateway for the Claude API, yet the reasoning is there, encrypted in the block's `signature`. On Claude models with preserved thinking, callers send each response's whole `content` array back, so they need these blocks. A library, proxy or gateway should hand them to the caller, along with one more response item, the array named `input_transformations`.